After a company reorganization, Mei, a systems engineer, has to rebuild the shared spaces in Zoom chat and shift several channels from one space to another. She planned to use the administrator-level management permission for the whole job.

That scope is `chat:write:admin`, labeled "Manage Chat Message Info" in the classic OAuth scopes reference of the Zoom plugin in Anthropic's knowledge-work-plugins repository. It covers shared space management: creating and deleting spaces, updating settings, adding or removing members, promoting or demoting administrators, and transferring ownership. Custom emojis are covered too.

Four APIs listed under `chat:write` are missing from the admin scope: Delete a chat file, Move shared space channels, List pinned history messages of channel, and Perform operations on the message of channel. Mei can rebuild the spaces with `chat:write:admin`, but the call for moving channels is listed under `chat:write`.